**Q: Every Friday I do the same tedious thing by hand. Am I right that Claude for Small Business can turn that into something I just trigger by name?**

Yes. The `build-agent` skill in the Claude for Small Business plugin takes a task you keep doing by hand, such as a weekly chore, and turns it into a named, reusable skill or workflow. You can then run it by name or put it on a schedule. To learn the task, `build-agent` either watches you do it once or listens while you describe it.